An online craft marketplace runs an agent on Managed Agents that renames uploaded product photos and files them into folders. The chore is simple, and the developer searches the agent's setup for a way to make Claude act without deliberating.

No such switch exists there. With Managed Agents on Claude Platform, thinking (Claude's reasoning before it answers or calls a tool) is always on. Turning it off is available only on the Messages API, where a request sets `thinking.type` to a value the model accepts.

The control to use with Managed Agents is effort: lower it on the agent's model. Lower effort gives faster or cheaper responses, and Claude can still think about the rare hard request. It is also the better first step on the Messages API, since turning thinking off lowers quality on tasks with several steps and many models don't allow it.